**Count first, resume second**

An application can size up a paused Claude turn and then continue it with the very same resumption token, since counting leaves that token usable. There is no need to strip the `resumption` field from the request beforehand, and the figure returned includes the incomplete block left at the pause. These guarantees come from the token counting endpoint's support for Resumable Messages, which is in beta.